**`advisor_20260301`: the Messages API tool definition**

`advisor_20260301` is the `type` value that adds the advisor tool to a Claude Messages API request. The tool lets the executor, which is the model named in the request's top-level `model` field, consult a more capable advisor model during generation. The entry belongs in the `tools` array, uses the name `"advisor"`, and carries the advisor's model ID:

```json
{"type": "advisor_20260301", "name": "advisor", "model": "claude-opus-5-6"}
```

Because the feature is in beta, the request must also include the beta header `advisor-tool-2026-03-01`.